**Q: Three of our org admins each made a Console Admin API key last week for unrelated scripts. Could those keys touch Safety Cases too?**

They can if the beta Safety Cases API was already available to your organization when the keys were created. On Claude Platform, the credential for that API is an ordinary Console Admin API key. An organization admin creates it with no scopes to select, and every such key created while the API is available gets access, whatever it was meant for.

So limit who can create and hold Console Admin API keys, and delete any that you don't need. Two kinds of keys are left out: a key created before the API was available never gains access later, and keys from a test organization don't get it.